**How would I even know if I've become the bottleneck at my own startup?**

Anthropic's Founder's Playbook offers three telltale signs for Launch stage founders. Decisions that ought to take an hour now wait a week for you to get to them. Support requests stack up because you're the only one who knows the answer. Operational tasks get done only when you personally remember them.

If that sounds familiar, the playbook prescribes an all-out audit of everything you handle yourself, from the smallest task to the highest-stakes decision. The purpose is to sort out what can be systematized, what can be delegated, and what still merits founder time and attention.